**The "migrate many files in parallel" workflow pattern**

"Migrate many files in parallel" is a three-step pattern for Claude Code dynamic workflows, which are scripts Claude writes to orchestrate many subagents. First, the workflow discovers the files to migrate. Next, it transforms each one in an isolated copy so that edits don't conflict. Last, it verifies each result. A JavaScript-to-TypeScript conversion can be requested like this:

```text
use a workflow to migrate every component under src/components/ from JavaScript to TypeScript, working on each file in its own isolated copy
```